# Troubleshooting: a cost code shows less spend than expected in Claude Enterprise

**Symptom.** In Organization settings > Spend > Usage > Spend by tag, a tag value such as `CC-1042` under the tag `cost_code` shows a small amount, while the "No tag" row, which holds spend with no value, is large.

**Seats covered the work.** The report leaves out usage covered by seats. A busy project whose members work mostly on seats can show little spend or none.

**The comparison is with an invoice.** Figures are shown after the organization's discount and before credits, so they may differ from the invoice. Even past months can still change.

**The usage is recent.** New usage sometimes lands under the previous tag or under no tag. This usually corrects itself within a few days.

**The project is missing altogether.** Projects with no usage in the selected dates are not listed. When grouping by project, work done outside projects appears as "Not in a project."

**A required tag was bypassed.** Requiring a tag on chats and sessions makes Claude prompt for a value, but it does not block work. Untagged usage can still come from Claude Mobile, Claude for Office, Claude in Chrome, voice mode, incognito chats, the Claude API, Remote Control, background sessions, Cowork scheduled tasks and earlier versions of Claude Code.

**The chat tag was not applied.** Some background work is never tagged. If Claude can't check a tag in time, the message is sent without it, and that usage can't be tagged afterward.

**The team ran Research.** Part of the cost of every Research run goes untagged, although the chat's own messages still count under its project or tags.

Organization and personal data exports are a poor cross-check, because they may not include chat tags yet.